**Need a copy-paste Azure CLI snippet that lets Anthropic use my key for Claude encryption.**

Two commands do it for Claude's customer-managed encryption keys (CMEK). The first looks up the vault's resource ID, and the second assigns the role on your key:

```bash
VAULT_ID=$(az keyvault show --name <your-vault-name> --query id -o tsv)

az role assignment create \
  --role "Key Vault Crypto Service Encryption User" \
  --assignee-object-id <sp-object-id> \
  --assignee-principal-type ServicePrincipal \
  --scope "${VAULT_ID}/keys/<your-key-name>"
```

Fill in your vault and key names. For `<sp-object-id>`, use the `id` field of Anthropic's service principal, not the application's client ID. That `id` appears in the output of `az ad sp create --id 8635ae1a-3e5d-44e8-a4ed-e0f614466f87`. If the service principal already exists, this command prints it:

```bash
az ad sp show --id 8635ae1a-3e5d-44e8-a4ed-e0f614466f87 --query id -o tsv
```